**What's the valid way to say "this field is a string or null" in a schema for Claude Opus 5.6?**

Write an `anyOf` that lists the original schema and `{"type": "null"}`:

```json
{
  "anyOf": [
    {"type": "string"},
    {"type": "null"}
  ]
}
```

This form replaces the `nullable` keyword in schemas for structured outputs and strict tool use. On Claude Opus 5.6, most keywords that aren't part of JSON Schema return a 400 error, so look through your schemas for other nonstandard keywords and remove them as well. If the schema belongs to a tool, changing it counts as an edit to the conversation, so make the change in new conversations if you can.